Farah once relied on an automated morning summary that repeated old items and announced a calm day when it had actually failed to read a channel. Before trusting another scheduled job that nobody watches, she wants to know how it breaks.

The run steps of `daily-brief/`, the Claude Managed Agents quickstart in Anthropic's claude-quickstarts repository that posts a weekday brief to Slack, are written to fail well unattended:

- Each source has a bookmark, which replaces reading "the last 24 hours".
- A ledger guards against repeats.
- A source that could not be read is reported as unreadable rather than as a quiet day.
- The preferences store is read-only, and the agent re-reads it every run.
- The Slack token is a vault credential that the sandbox never sees.

The ledger and the unreadable report address the two failures Farah met before.